The plan review in the road trip planner quickstart (anthropics/claude-quickstarts) costs one extra agent and needs no queue, no webhook and no second session. The reviewer runs as a thread that lives inside the existing Claude Managed Agents session. Lifecycle events from that thread cross-post to the event stream the page already holds open. Messages between the planner and the reviewer are persisted events, so the exchange survives a page reload like the rest of the conversation.